**I have a bare `Bash` ask rule, yet Claude Code runs commands without asking since I enabled the sandbox. Is my rule being ignored?**

Check `sandbox.autoAllowBashIfSandboxed`. With sandboxing enabled and this key `true`, sandboxed Bash commands run unprompted, even under a bare `Bash` or equivalent `Bash(*)` ask rule. The sandbox stands in for that whole-tool prompt, except in plan mode and in auto mode (v2.1.345 or later).

```json
{
  "sandbox": {
    "autoAllowBashIfSandboxed": true
  }
}
```

Several checks survive. A content-scoped ask rule such as `Bash(git push *)` still forces a prompt. Some other sandboxed commands can still go through the regular permission flow. Commands that won't run sandboxed, such as excluded commands, obey the bare `Bash` ask rule as usual.